**Q: I've been on call for years and I like short commands. Is there a reason to write more than "investigate this" when I hand an alert to Claude Tag?**

The extra words each do a job. Consider this prompt, posted as a reply in the alert's Slack thread:

```text
@Claude investigate this alert: when it started, what changed around then, and what you'd look at first. Post findings here.
```

"When it started, what changed around then" points Claude Tag's work at diagnosis. "Post findings here" keeps the trail in the alert's thread, so whoever picks up the issue can read what was found. The investigation depends on the channel having a Monitoring connection, such as Datadog, Sentry or PagerDuty.